The growth-pulse skill in Anthropic's Small Business plugin describes its named connectors, such as HubSpot, Shopify and Mailchimp, as "the tested paths, not a wall." When an owner wants to use a tool that isn't connected or listed, Claude is told to offer `build-connector`. That option checks the connector directory first and otherwise connects through Zapier, never hand-building against a raw API. After the connection exists, the tool works as one more optional connector under the same approval gates.